**Which models in a retried request cost nothing?**

A model that never ran on a request adds nothing to the bill. That covers two situations on the Claude API: the attempt could not start, or sticky routing passed over it, as happens to the first model on later turns that still send `fallbacks`. At the other end, the model whose attempt answered the request is charged every time, at its own prices. These rules are part of the pricing for server-side fallback, the beta feature that retries a refused request on another model.